An operations team that wants to open an alert when its customer-owned storage bucket fails Anthropic's daily check, and close the alert when the bucket passes again, has had a signal for each moment since November 23, 2026. The signals come through organization webhooks on Claude Platform, which are in beta. A failed check triggers `external_storage.failed`, and a later pass triggers `external_storage.recovered`.